**Custom tool call came in with `evaluated_permission: "allow"`. Anything to confirm first? (Claude Managed Agents)**

No. In Claude Managed Agents, which is in beta, `evaluated_permission` reports the outcome of the permission policy for a tool call, and `allow` means the call is cleared. Custom tools are executed by your application, so you run the tool and then send its result back to the session. Don't send a `user.tool_confirmation` event for this call: confirmations are only for calls that evaluated to `ask`, and the API answers any other with a 400 error. One exception applies to running it: if the call closed before you got to it, for example after an interrupt, skip it.